**Renaming permissions after moving a workout planner**

A fitness app's workout planner signs its own requests and has IAM policies written for the `bedrock` namespace. After pointing it at Claude Platform on AWS, the developer needs to know what to sign for and which permissions to write.

Access control is still AWS IAM, in standard policy syntax, granting or denying specific API actions on specific workspaces. One string serves as both the SigV4 service name (used when signing requests) and the IAM action namespace: `aws-external-anthropic`. Actions follow the pattern `aws-external-anthropic:<Action>`. This statement allows real-time inference across workspaces:

```json
{
  "Effect": "Allow",
  "Action": ["aws-external-anthropic:CreateInference"],
  "Resource": "arn:aws:aws-external-anthropic:*:*:workspace/*"
}
```

The statement isn't a complete policy. Every calling principal also needs `sts:GetWebIdentityToken` and `sts:TagGetWebIdentityToken`.